The `confirm` callback of the Anthropic Python SDK's beta computer toolset (`computer_toolset_20260801`) sees the tool and its input. It does not see what a click does on the screen. If the desktop has applications that can send, pay or delete, have a person approve clicks too. The callback below sends every call, clicks included, to `ask_user`, a prompt function you provide.

```py
import json
from anthropic.tools.computer import BetaComputerConfirmContext

def confirm(context: BetaComputerConfirmContext) -> bool:
    return ask_user(f"Allow {context.member}?\n{json.dumps(context.input.to_dict(), indent=2)}")
```